A pull request can clear Claude Approvals and still lack an approving review from Claude. That can happen when `claude[bot]` opened it and the Claude Approvals GitHub App isn't both installed and linked, when one of the changed files is a `.gitattributes` file, symlink or submodule pointer, when no rule covers a changed file, or when a rule in `.claude/approvals.yml` is set to `claude: comments`. Where GitHub requires an approval, a person has to give it. The check's title, the status text beside its name, reads **Passed; no approval from Claude** in this situation.